An agency facing a legal hold or records request may find that it reaches back to the period when staff worked in the browser-based web app. The person to contact in that case is the agency's Anthropic representative. This applies to Claude for Government Web, which is now retired and can no longer be opened by users, even though Anthropic still holds its conversations, projects, and files.